**Q: Source type is `github`, spelled right. `claude plugin validate` still says `Invalid input`. Why?**

A correct type name isn't enough. In a Claude Code `marketplace.json`, each plugin entry's `source` object has to match its type in full. If a required field is missing, or is present with the wrong type of value, the object matches no source type and validation fails with `Invalid input`.

For a `github` source, check `repo` first, because `github` without `repo` fails in exactly this way. The same rule applies to the other known types, so compare the entry against the required fields of whichever type you used, and confirm that each value has the expected type.